Pinning each running Claude conversation to its last `system` and `tools` protects preserved thinking, but it must not leave an unsafe tool or instruction active until the conversation ends. Both kinds of safety change are delivered by adding to the history. A revised instruction arrives as a system message appended mid-conversation, and a withdrawn tool is announced through an appended `tool_removal` block.